**Q: How do I control whether a new MCP tunnel lands in our staging workspace or the production one?**

Use the workspace picker in the Claude Console sidebar before you create it. MCP tunnels on Claude Platform (research preview) are workspace-scoped, and a new tunnel belongs to whichever workspace is currently selected. For a staging tunnel, go to the **MCP tunnels** page at `platform.claude.com/workspaces/default/resources/mcp-tunnels`, select the staging workspace in the picker, and only then click **New tunnel**. Check the picker each time, because a tunnel created while production is selected belongs to production. Creating a tunnel requires the admin role in your organization.